**An acknowledged page that goes quiet**

Someone acknowledges a page, the thread then falls silent, and the signal keeps firing. Under Anthropic's On-Call Kit, Claude does not page again on its own initiative. Once the team's waiting period has passed (30 minutes in the template's placeholder), the permitted response is a single nudge in the thread identifying the signal that is still firing, with no second nudge afterwards. The state is also recorded in `paging-log.md`. The kit's ONCALL.md policy names this case "ack-then-silence".